During single-machine setup for Claude for Government, Claude Desktop may ask permission to use an inference address that lies outside the agency's Claude for Government host. The user withholds **Allow** in that case and repairs the configuration. The repair starts at the **Developer** menu (enable developer mode again if it is missing), continues in the configuration window's **Source** section with a corrected **Bootstrap config URL**, and ends with **Apply Changes** followed by **Save & Restart**. The mismatched value that calls for these steps is the **Gateway base URL**.